**We're adding a second AWS region. Can I reuse the Claude model strings from our first one on Amazon Bedrock, or should I check somehow?**

Check, because Anthropic model availability on Amazon Bedrock varies by region. The AWS CLI prints the inference profile IDs that you can call from a given region:

```bash
aws bedrock list-inference-profiles --region us-west-2
```

Put your new region where `us-west-2` is, and run it once per region you care about. An inference profile ID is the string you pass as the model on the `bedrock-runtime` endpoint. It consists of a routing prefix, a period, and the base model ID, as in `global.anthropic.claude-opus-5-6` for Claude Opus 5.6. AWS adds prefixes over a model's life, so a list you saved earlier can be out of date.